BambooHR's listing in the Claude marketplace names four situations where it considers the connection to Claude useful. They are answering people questions in the middle of another task, pulling headcount or turnover numbers before a meeting, clearing a backlog of time off requests, and checking a candidate's status "without opening the ATS," the applicant tracking system.